Kenji is a researcher at a travel company with a new project: set up a study, write the questions that screen applicants, prepare a survey, check the consent paperwork, and shut the study down when it ends. He wants to know which of these steps an assistant connected to Rally has tools for.

The Rally MCP plugin in the Claude marketplace lists these tools for building and managing studies:

```
build_study
build_screener
build_survey
close_study
get_consent_forms
```

The names line up with Kenji's list: `build_study` for the study, `build_screener` for the screener, `build_survey` for the survey, `get_consent_forms` for consent forms and `close_study` for closing it. The plugin's description says Rally's MCP server lets users manage studies and draft new ones through conversation.